Seeing only the new Secret name across all pods is the condition for continuing a connect token replacement on a Helm install of an MCP tunnel in Claude Enterprise. If any other name appears, do not proceed. This command lists the names, with `mcp-tunnel` standing for your install name:

```bash
kubectl -n mcp-tunnel get pods -l app.kubernetes.io/instance=mcp-tunnel,app.kubernetes.io/component=gateway \
  -o jsonpath='{..env[?(@.name=="TUNNEL_TOKEN")].valueFrom.secretKeyRef.name}'
```

It selects the gateway pods by label and reads the Secret that each one references for `TUNNEL_TOKEN`.